# A pairing session: getting supplier invoices into named fields with Claude

Priya had a folder of supplier invoices in plain text and a table waiting for their values. Tomás, who had built on Claude Platform before, sat down with her.

**Priya:** I can ask Claude what an invoice says. My code needs separate fields, though.

**Tomás:** Then you want structured outputs. You send a JSON schema along with the request, and Claude's response follows it, so free-form text comes back as fields your program can read.

**Priya:** I have to write a JSON schema?

**Tomás:** You decide the shape, yes. Since you use the Anthropic Python SDK, a Pydantic `BaseModel` class can play the role of the schema.

```python
import anthropic
from pydantic import BaseModel


class Invoice(BaseModel):
    invoice_number: str
    customer_name: str
    total_amount: float


client = anthropic.Anthropic()
invoice_text = "Invoice #12345\nCustomer: Acme Corp\nTotal: $500.00"

response = client.messages.parse(
    model="claude-opus-5-6",
    max_tokens=4096,
    output_format=Invoice,
    messages=[
        {"role": "user", "content": f"Extract invoice data from: {invoice_text}"}
    ],
)
print(response.parsed_output)
```

**Priya:** `output_format=Invoice` has no parentheses after `Invoice`.

**Tomás:** Right. That parameter receives the class itself. The invoice text takes a different route: it sits in a normal user message, after a short instruction.

**Priya:** I have seen `strict: true` in tool definitions. Is that related?

**Tomás:** That setting turns on strict tool use. It runs on the grammar pipeline that structured outputs also use. For your job, what you need is the response in the shape of `Invoice`, and `output_format` gives you that.